Ingrid runs developer standards at an insurer. She has a backlog of rules, some company-wide and some specific to one repository, and is unsure which of them deserve formal packaging for the coding agent.

Anthropic's AI-native SDLC playbook presents skills as the means by which an organization puts its institutional knowledge to work. A skill is a set of instructions for Claude that are explicit, kept under version control, applied broadly, and updated in one central place when the policy changes.

To sort her backlog, Ingrid can use the playbook's rule of thumb. Institutional knowledge that has to be applied consistently gets a skill. Anything that belongs in CLAUDE.md (the repo file Claude reads at the start of every session) or in a prompt should not be turned into a skill. A repo's build and lint commands, for instance, are listed among CLAUDE.md contents.